Marco runs a small game studio and often leaves Claude Code working while he goes to meetings. He would like to send a message from his phone's chat app, have the running session react to it, and get an answer back in the same chat.

A channel covers this. In Claude Code, a channel is an MCP server that pushes events into a session that is already running, so Claude can respond to things that happen while Marco is away from the terminal. Channels can be two-way: Claude reads the inbound event and sends its reply back through that same channel.

Channels are in research preview, and the preview includes Telegram, Discord, and iMessage. Since Marco's studio already talks on Discord, that is the channel that fits him.